A property management company runs a tenant chat built on the Messages API and a maintenance scheduling agent built on Managed Agents. Both need new operator instructions partway through, and the company wants one model that handles this in both places.

Mid-conversation system messages cover the two cases: a `role: "system"` entry in `messages` for the chat, a `system.message` event for the agent. On the Claude API and on Claude Models on Google Cloud (Anthropic managed), both APIs offer the feature for the same thirteen models:

- Claude Fable 5.2, Claude Fable 5.1, Claude Fable 5
- Claude Mythos 5.2, Claude Mythos 5.1, Claude Mythos 5
- Claude Opus 5.6, Claude Opus 5.5, Claude Opus 5, Claude Opus 4.8
- Claude Sonnet 5.6, Claude Sonnet 5.5
- Claude Haiku 5.5

Any of these serves both products on those two platforms. Other platforms have their own lists.